Oliver teaches a data course whose lab environment reaches Claude through Google Cloud, Anthropic managed. He wants to show students which models are available, and his example with an Anthropic API key doesn't match that setup.

On Google Cloud (Anthropic managed), the List Models call goes to `claude.googleapis.com`. The project ID and workspace ID are part of the URL path, and the bearer token is an access token printed by gcloud:

```bash
curl https://claude.googleapis.com/v1/projects/$ANTHROPIC_GOOGLE_CLOUD_PROJECT/locations/global/workspaces/$ANTHROPIC_GOOGLE_CLOUD_WORKSPACE_ID/invoke/v1/models \
    -H 'anthropic-version: 2026-10-21' \
    -H "Authorization: Bearer $(gcloud auth application-default print-access-token)"
```

Oliver sets `ANTHROPIC_GOOGLE_CLOUD_PROJECT` and `ANTHROPIC_GOOGLE_CLOUD_WORKSPACE_ID` before running it. The location segment is `global`, and the familiar `/v1/models` path follows `/invoke`.